A stage lighting rental company serves Claude's connection to its equipment calendar from two machines. The older machine is going to recycling, and the technician opens the instructions for taking the connection down entirely.

Those instructions are the wrong fit. The connection is an MCP tunnel in Claude Enterprise, and removing a tunnel is permanent. Its archive step disconnects the tunnel's clusters and hosts, which would cut off the newer machine as well. When another cluster or host keeps serving the tunnel, use the procedure to remove one cluster or host, and leave the tunnel itself in place.

One more situation has its own path. Suppose the technician were retiring the machine because she suspected that the tunnel was compromised. She would then follow the procedure for responding to a compromised MCP tunnel instead of the normal removal.